An open-source maintainer publishes a Claude Code plugin that ships a theme and a monitor. After updating Claude Code she runs her usual check on the plugin and gets a warning about a manifest she hasn't touched. She wonders whether her users' installs are broken.

They are not. As of Claude Code 2.1.129, plugin manifests should declare `themes` and `monitors` under an experimental block:

```
"experimental": { ... }
```

Top-level declarations still work, so her existing manifest keeps functioning. What changed is that `claude plugin validate` warns about them, and that is the message she saw. To follow the recommended layout, she moves the `themes` and `monitors` declarations from the top level of the manifest into `"experimental"` and runs `claude plugin validate` again.